On a building site, concrete trucks are booked only after the site manager signs off. The scheduling app's developer implemented this by watching for a result on a custom sign-off tool: once a result exists, the app books the trucks.

That test is unsafe in a Claude Managed Agents session with async tools. A script that the agent runs can send a custom tool's result itself if its calls can use a credential that the API accepts for that. A `user.custom_tool_result` is therefore no proof of approval.

The event can't settle who wrote it. A result that appears before you send yours isn't yours, and the call ID doesn't show who wrote a later one. Check the manager's approval in your own code that books the trucks, or put `always_ask` on the booking tool.